**Q: Before we move our org-management tooling to Anthropic API version `2026-10-21`, can I count on error responses to tell me what broke?**

Not for removed fields. On `2026-10-21`, several Admin API and Claude Enterprise responses stop including their old field, and no error reports it. Newer SDK and `ant` CLI releases send this version by default, so an upgrade alone can trigger the change. Search your code for these reads:

| Responses | Old | New |
| --- | --- | --- |
| RBAC groups | `roles` | `role_ids` |
| RBAC group members | `group_id` | `rbac_group_id` |
| RBAC roles | `name` | `display_name` |
| Rate limits | `group_type` | `group.type` |
| API keys | `workspace_id` | `scope` (different values) |
| Claude Enterprise Analytics per-user usage and cost | `actor.email` | `actor.email_address` |
| Claude Enterprise Analytics activity summaries | `summaries` | `data` |